Beatrice prefers flashcards, back-and-forth questioning and IRAC practice to multiple-choice sets, and she worries that her study plan will only count the practice she avoids. In the law-student plugin of Anthropic's claude-for-legal repository, those methods feed the plan too.

The flashcards skill can run with a session flag, and its results land in the study plan:

```
/law-student:flashcards --session <n>
```

Session completions from `/law-student:socratic-drill` and `/law-student:irac-practice` also append to the plan's session history, the `session_history` list in `study-plan.yaml`. This matters for Beatrice because the study-plan skill adapts from that list. It reads low scores and weak subtopics there, and it treats scheduled sessions that do not appear there as a sign that the student is falling behind.